Typesetting commands and box formatting take attention away from how a lesson actually teaches. An instructor who would rather spend that effort on refining pedagogy can photograph handwritten equations and hand over the conversion work. The tool that makes this possible is Claude, which reads visual content such as handwritten notes and rewrites the mathematical notation as proper LaTeX syntax for a formatted course document.